**`session.thread_status_terminated` for workflow run threads**

For a thread belonging to a workflow run in Claude Managed Agents (beta), `session.thread_status_terminated` is the event that tells you the thread is done. It arrives on the primary thread's stream, `/v1/sessions/{session_id}/events/stream`. A workflow run is the server's execution of a program written by the primary thread's agent. The event signals completion only: no event records the result that the thread returned to the workflow.